Amara is a biology postdoc on a shared Linux workstation. Her Claude Code install failed on permissions, and she has been opening folders one at a time to see which of them she can save files in.

One loop in Bash or Zsh tests all five install directories that Claude Code uses by default on macOS and Linux. It creates any directory that is missing, then reports whether each can be written to:

```bash
for dir in ~/.claude/downloads ~/.local/bin ~/.local/share/claude ~/.local/state/claude ~/.cache/claude; do
  mkdir -p "$dir" && test -w "$dir" && echo "writable: $dir" || echo "not writable: $dir"
done
```

Each folder produces one line beginning with either `writable:` or `not writable:`. If any folder comes back as not writable, or the install error names a path inside one of them, the next step is to take ownership of all these directories and run the install command again.